`-p` mode, the non-interactive way to run Claude Code (`claude -p`), differs from an interactive session in which commands it supports. User-invoked skills and custom commands work, and you run one by starting the prompt with `/skill-name`. Skills from MCP servers aren't supported. Built-in commands that only run in the terminal interface, such as `/login`, aren't available.

```bash
claude -p "/skill-name"
```